Where should a reviewer look closely when hunting for case or grader bugs in an eval for a Claude API application? One good place is any item where the ranking is upside down, such as a bare-bones prompt passing while a much stronger prompt fails. Opening that case and tracing how the grader scored each answer is likely to turn up a defect, since real reversals are far rarer than bugs. Claude Platform's eval health checklist calls these cases inverted items and treats them as a smoke test.